A warranty-claims classifier is about to be tuned automatically, and the reviewer asks how anyone will know an improvement is real, not luck or overfitting to the examples.

For the `/claude-api hillclimb` search, a Claude API skill command run in Claude Code, two settings decide whether the answer can be trusted.

First, hold out a split of the test cases that the search never reads. Adoption of each change is judged there, which catches changes that fit only the tasks the search saw. In Anthropic's tau2-bench retail runs on earlier models, this is how the prompt edits were caught.

Second, repeat the baseline before the first change. Identical runs of one starting configuration differed by several tasks in those measurements. The repeats give the adoption gate, the test a change must pass to be kept, a noise bar to compare against.